**How to delete a message batch on the Claude API**

A message batch is a group of Messages requests submitted together through the Message Batches API for asynchronous processing. While the batch exists, the platform keeps both the request data and the response data for up to 29 days. That period starts when the batch is created. You can remove a batch sooner than that, and the steps depend on whether processing has finished.

**Step 1: Poll the batch status.** Find out whether processing has ended or the batch is still in progress.

**Step 2: Cancel the batch if it is still running.** A batch in progress has to be canceled before it can be deleted. Cancellation might not take effect immediately, so poll the status again before moving on.

**Step 3: Retrieve the results you want to keep.** Each request has a `result` field showing whether it `succeeded`, `errored`, was `canceled`, or `expired`. Match results to your own records by `custom_id`, because order is not guaranteed.

**Step 4: Delete the batch.** Put the batch's ID in the path and call the endpoint:

```
DELETE /v1/messages/batches/{batch_id}
```

After processing, this call is allowed at any time, whether an hour or two weeks later.

The data is on the server in the first place because of how batching works. Requests are not answered at the moment they arrive, so the inputs have to be stored while they wait, and the outputs have to be stored until the batch completes and you retrieve them.